A spend-cap handler that never runs may be sitting below a broader 429 handler. In the Claude Python, TypeScript, and C# SDKs a class catches its subclasses too, so the handler for a specific error code belongs above the one for its status. In Python, with `send_request` standing for your own call:

```python
try:
    send_request()
except anthropic.EnforcedSpendLimitReachedError:
    ...  # monthly spend cap
except anthropic.RateLimitError:
    ...  # remaining 429s
```

TypeScript checks `Anthropic.EnforcedSpendLimitReachedError` before `RateLimitError`, and C# catches `Anthropic.Models.AnthropicEnforcedSpendLimitReachedException` before `AnthropicRateLimitException`.